A scheduled task that relies on files or tools on someone's computer needs that machine powered on with the Claude desktop app open. Some local tools likewise depend on the desktop app being open. Apart from those cases, a Claude Enterprise user finds that most scheduled tasks continue unchanged and that connectors, skills and plugins come along in the move to unified Claude, where chat and Cowork are a single experience.